Where do an Anthropic workspace's spans end up? They go to each enabled OpenTelemetry destination whose coverage includes that workspace, which can be more than one. Destinations sit at the organization level: the organization owns the destination, and the destination lists which of its workspaces it covers. In Terraform, this object is read with the `anthropic_beta_telemetry_destination` data source from the Anthropic provider, which is in public beta.